Among the effects of SEP-2322, the Multi Round-Trip Requests proposal for the Model Context Protocol (MCP) created on 2026-02-03, is a reduced dependence of the HTTP transport on SSE streams. The proposal explains that SSE streams cause problems in a lot of environments that cannot support long-lived connections. It describes a reduction in that dependence, not a complete removal of SSE. Changes made after the proposal became Final appear in the current MCP specification and its changelog.